**Q: My Claude Code `PreToolUse` hook returns `"defer"` so my wrapper around `claude -p` can collect input in its own UI. Claude made three tool calls in one response and the hook deferred all three. Do I get three pending calls?**

No, at most one call stays pending. Claude Code keeps the first call your hook deferred, and the `deferred_tool_use` field in the result names it. Any other call the hook deferred is refused, and Claude Code tells Claude to make that call again. When Claude repeats it, your `PreToolUse` hook runs on the repeated call, so you get another chance to decide.

Check your version if you see something different. Before v2.1.349, Claude Code kept one deferred call and didn't run the others.